**Can my app just start sending Claude API usage to a customer's bill, or is there a step before that?**

There is a step first: your app links the customer, and then it bills requests to them. The feature is Linked billing, part of Claude Platform OAuth. Someone with the Admin or Billing role in the customer's Claude organization approves your app on `auth.claude.com`, and the organization pays for that usage at its own rates.

Anthropic's guide "Link and bill a customer" covers both steps and begins with a test customer.

Linked billing is in beta, so endpoints, parameters, and behavior can change, and it might not be suitable for production use. Only Claude API requests that send `billing_policy` need the beta header `user-profiles-billing-2026-10-01`.